`workspace_id` in a Safety Case file identifies the workspace that sent the messages under investigation in Enterprise Frontier Safeguards (beta). Its value starts with `wrkspc_`, or is `null` when the messages name no workspace. The same workspace shows up differently in `transcripts[].object_key`, the location of a message's Transcript: the folder there is the workspace's UUID, or `default` when no workspace is named.

```json
"workspace_id": "wrkspc_01AbCdEfGhJkLmNpQrStUvWx"
```

```json
"object_key": "transcripts/flagged/4da8b33b-8235-3151-ffb5-1e5cc2230505/MESSAGE_SOURCE_PUBLIC_API_SAMPLING_CALL-msg_01XFDUDYJgAACzvnptvVoYEL.json"
```